A student building a Windows study-group app asks to record on the line right after asking to enter the video call, and no recording ever appears. According to the Zoom plugin's Windows Video SDK cloud recording guide, a cloud recording that doesn't start is caused by the session not being fully joined.

The fix is to wait for `onSessionJoin` before starting. That callback belongs to the delegate, the class derived from `IZoomVideoSDKDelegate` that receives session events. The guide places the start call inside the override:

```cpp
void onSessionJoin() override {
    // Safe to start recording now
    recordingManager->StartRecording();
}
```

In this code, `recordingManager` is an instance of the guide's `RecordingManager` wrapper, whose `StartRecording()` method first checks `CanStartRecording()` and then calls the SDK's `startCloudRecording()`. The student moves the early call into this override.